**Checking whether background helpers are still running**

After spawning helpers, a lead agent may want to see which are active, idling, done or crashed. The Claude Cookbook's async subagents pattern, built in Python on the Anthropic SDK, keeps those states in `hub.status`, a dict on the shared message hub. The lead receives them as lines such as `helper1: active`, one per helper, with itself left out; with zero helpers the text is "(none)". The custom tool that delivers this takes no arguments and is named `get_status`:

```python
{
    "name": "get_status",
    "description": "Status of every helper (active / idling / done / crashed).",
    "input_schema": {"type": "object", "properties": {}},
}
```